**`COMPOSE_FILE` must be complete**

`COMPOSE_FILE` names the Compose files for the commands you run while upgrading a self-hosted Claude Managed Agents stack. It matters when the stack uses extra Compose files, and then it has to list all of them, `docker-compose.yml` included, along with `docker-compose.override.yml` if you have one. For a stack with an egress file:

```bash
export COMPOSE_FILE=docker-compose.yml:docker-compose.egress.yml
```